**Two LLM Calls to Reach the Right Specialist Prompt**

When different kinds of input deserve different instructions, one LLM call can decide what kind of input has arrived and a second can respond under the matching instructions. Each input therefore costs two calls: a classification that states its reasoning and its choice, followed by the specialist's answer. Anthropic's Claude Cookbook names this pattern routing and implements it in Python as `route()` in the "Basic workflows" notebook from December 19, 2024.

```python
def route(input: str, routes: dict[str, str]) -> str:
    """Route input to specialized prompt using content classification."""
```

The `routes` argument pairs route names with their prompts. The code exists to illustrate the core idea and is not meant for production use.